**Finding chats for a targeted compliance review**

A targeted compliance review of chats can start from a filtered listing of chat metadata. In Anthropic's Compliance API, that listing runs from earliest to latest, using `order_by` as the sort key, and chat id decides the order whenever the key is equal. The endpoint that behaves this way is called List chats, and it is requested as follows:

```
GET /v1/compliance/apps/chats
```